Before entering anything into a membership application, a gym manager wants an inventory of every box the PDF will accept input in. The pdf skill in the research-agent demo of anthropics/claude-agent-sdk-demos produces that inventory with one script, run from the directory holding the skill's FORMS.md:

```
python scripts/extract_form_field_info.py <input.pdf> <field_info.json>
```

The output is a JSON list of the PDF's fillable fields. A basic entry has four properties. The `field_id` is a unique ID for the field. The `page` is the page number, counted from 1. The `rect` is the field's bounding box, meaning the rectangle it occupies on the page. The `type` is one of "text", "checkbox", "radio_group" or "choice". Later, each value written to `field_values.json` must use a `field_id` from this list.